The morning after his company's move from Claude Console to Claude Enterprise, Kwame opens a terminal and Claude Code will not start. It tells him an old credential must be removed.

This is the intended effect of `forceLoginOrgUUID`, a managed setting his IT team deployed with the Enterprise organization's UUID. Without it, a leftover Console credential fails quietly: `/login` appears to succeed while usage continues billing to the old Console organization. With it, the failure is loud. Claude Code refuses to start and tells the user that the leftover `ANTHROPIC_API_KEY`, `ANTHROPIC_AUTH_TOKEN` or `apiKeyHelper` must be removed.

Kwame should look for the two environment variables in his shell profile, dotfiles and the `env` block of Claude Code's settings files, and delete any `apiKeyHelper` setting. Then he can run `claude`, use `/login`, and confirm the organization with `/status`.